**Sequence of a First Run: From Setup Check to Printed Trajectory**

The file `computer-use-best-practices/.claude/skills/first-run/SKILL.md` in Anthropic's claude-quickstarts GitHub repository defines `first-run`, a skill that has Claude lead a new user through a first computer-use agent run: an environment check, one safe browser-only task, then the trajectory viewer. The early steps happen in this order.

**First, dependencies.** Claude confirms that a virtual environment is active and the packages are installed:

```bash
python -c "import computer_use, playwright; print('ok')"
```

A failed import ends the walkthrough at this point, with Claude directing the user to the Installation section of `README.md`.

**Second, the API key.** Claude verifies that `.env` exists and holds a key, using a command that never prints the key:

```bash
[ -f .env ] && grep -q '^ANTHROPIC_API_KEY=.' .env && echo 'API key: set' || echo 'API key: missing'
```

**Third, macOS permissions.** The preflight is run in non-fatal mode, and Claude explains whatever warnings appear:

```bash
python -c "from computer_use.preflight import check_and_warn; check_and_warn(require=False)"
```

Missing permissions do not block progress yet. They matter only for the desktop `computer` tool, which the first task does not use.

**Fourth, the run itself.** While the browser-only task executes through `python -m computer_use`, Claude narrates the streamed output. Thinking appears as dim text, tool calls as cyan lines, tool results as yellow lines, and there is a `[usage]` line.

**Fifth, the result.** Once the task finishes, Claude points out the `trajectory: runs/...` path that was printed. The trajectory viewer comes next, where the user can see what the model saw.